Scoping, running parallel threads, reviewing, and assembling are the four activities Claude takes on after a user explains the job to be done. This division of labor, with the person stating the need and Claude running the process, comes from the Claude changelog, which words it as "Describe what needs to get done and Claude manages the work."